Pressing Tab does nothing, even though a developer on a concert-setlist app has just generated the helper file meant to finish his Claude API commands. He uses zsh and the `ant` CLI, the terminal tool for the Claude API, and his terminal window has been open since before he created the file.

Shell completion for `ant` in zsh takes two steps, and he has done only the first. The first writes the completion script that the CLI ships into a file named `_ant`:

```bash
ant @completion zsh > "${fpath[1]}/_ant"
```

The second step gets zsh to pick it up. He can restart the shell, or stay in the current session and run:

```bash
autoload -U compinit && compinit
```

Either choice completes the installation. These commands are specific to zsh; `ant` also ships completion scripts for bash, fish and PowerShell, each installed with its own command.